Deciding who gets a support ticket may need only the intent label and not the summary that Claude writes alongside it. Using one part on its own is practical when the prompt has Claude place the summary in `<summary>` tags and the label in `<intent>` tags. With that separation by XML tags, regular expressions extract each piece independently.